Six values configure an Android app built on Zoom's Meeting SDK: a signing identity (`ZOOM_SDK_KEY`), a server-side signing secret (`ZOOM_SDK_SECRET`), a meeting identifier (`ZOOM_MEETING_NUMBER`), a meeting passcode (`ZOOM_MEETING_PASSWORD`), a signature role (`ZOOM_ROLE`) and a host authorization token (`ZOOM_ZAK`). That list of six environment variables comes from the Android Meeting SDK reference bundled with the Zoom plugin for Claude, which sits under `partner-built/zoom-plugin` in the anthropics/knowledge-work-plugins repository on GitHub.